**Q: There are four of us running our Claude for Government tenant. If a colleague quietly gives someone admin rights, will the rest of us ever hear about it?**

You will. Claude for Government tenant administrators get an email whenever one of them adds or removes an administrator, so a change to the tenant administrator list is reported to the group.

Certain changes that come from directory sync trigger an email as well. Tenant administrators are notified when directory sync:

- changes the address of a tenant administrator or of a Primary Owner
- turns a tenant administrator's account off or on

Note the difference in scope: the address notification covers both tenant administrators and Primary Owners, while the off-or-on notification is about tenant administrator accounts.